A workflow run on a feature branch, or one started by something other than a push, shouldn't get a deploy token for the Claude API. To accept only runs triggered by pushing to main in a single repository, require `ref = "refs/heads/main"` and `event_name = "push"` together with the repository and owner IDs. Matching the token's subject is avoided, since GitHub Actions formats it in more than one way. In the Anthropic Terraform provider these conditions go in the `match` argument of `anthropic_federation_rule`:

```hcl
match = { claims = { repository_id = var.github_repository_id, repository_owner_id = var.github_repository_owner_id, ref = "refs/heads/main", event_name = "push" } }
```